**Q: For redundancy we added two hosts to our Claude Enterprise MCP tunnel, and I'd love to keep both online throughout a certificate option change. Possible?**

Not both of them. With two added hosts, remove one added host before you add the second install, which is the install that uses the new certificate option. All installs must total at most three tunnel clients (pods and hosts), or one can be refused, and both installs count toward the tunnel limits during the change. The removal is temporary. After the second install passes the setup page's tool call test, a later step of the change adds the removed host back, with the second install as its first host.